**Can I repoint an external key config at a different provider key once a workspace uses it?**

We've run on one CMEK config in our Anthropic organization for a while, and I figured I could simply edit its provider details later on. Will that work?

Plan on it not working. In the Claude API, a CMEK external key config (the beta `BetaExternalKey` object) has provider fields that become effectively immutable once any workspace references the config. A single referencing workspace is enough. The reason is decryption: data that has already been encrypted needs that config in order to be decrypted. Get the provider details right before the first workspace attaches, and you can review them with `GET /v1/organizations/external_keys/{external_key_id}`.